**We run a Claude Enterprise MCP tunnel on three Docker Compose hosts, and all of them spent a while on the wrong tunnel. Is revoking the first host's token there enough?**

It isn't. The revocation after a domain or ID correction covers the tokens that your install used on the wrong tunnel and also the tokens that its added hosts used there, so account for all three machines. One exception applies: a token that one of the wrong tunnel's own installs still uses must be kept. The revoking is done by an Owner on the wrong tunnel's page, opened from **Organization settings > Tunnels** in claude.ai. If yours is a research preview tunnel, these steps apply only on release 3.0.0 or later.